# Worked example: growing a Claude Code plugin manifest from one key

A team starts the plugin `deploy-tools` for Claude Code. The smallest valid `.claude-plugin/plugin.json` is `{ "name": "deploy-tools" }`, because `name` is the sole required key. The team writes it in kebab-case, and all of the plugin's components are namespaced under it. They then extend the file:

```json
{
  "name": "deploy-tools",
  "displayName": "Deploy Tools",
  "dependencies": ["secrets-vault"],
  "skills": ["./extra-skills/"],
  "hooks": "./config/extra-hooks.json",
  "mcpServers": {
    "deploy-api": {
      "command": "node",
      "args": ["${CLAUDE_PLUGIN_ROOT}/server.js"]
    }
  },
  "userConfig": {
    "api_token": {
      "type": "string",
      "title": "API token",
      "description": "Token for the deployment API",
      "sensitive": true
    }
  }
}
```

The UI now shows "Deploy Tools" in place of the identifier. Through `dependencies`, which takes strings or objects, the manifest says that `secrets-vault` must be enabled for this plugin to work. When a user enables the plugin, Claude Code prompts for the `userConfig` value `api_token`.

The folder `extra-skills/` is scanned in addition to the default `skills/`. It may contain `<name>/SKILL.md` folders or hold a `SKILL.md` directly, and `"."` would name the plugin root.

The hook file loads together with `hooks/hooks.json`, and the inline `deploy-api` server, keyed by name, loads together with `.mcp.json`. Should the name `deploy-api` be declared twice, the later declaration wins. The `mcpServers` key could also reference a `.json` file or an `.mcpb` or `.dxt` bundle. An `lspServers` key would load alongside `.lsp.json`. All three keys accept a `.json` path, an inline object, or an array of either.

To provide a message channel later, the team would add an object to a `channels` array, bound to one of the plugin's MCP servers such as `deploy-api`.